The client code for a comic-book translation tool builds every URL from a base that includes a workspace. The tool uses Claude Models on Google Cloud (Anthropic managed), and its developer is adding a call that fetches the cases Anthropic sends for review.

That call goes to the Safety Cases API, which is in beta on this platform and is part of the Compliance API. Once the Compliance API is on, the setup has three parts:

1. **URL.** Use the base URL without the workspace and append the API's path, such as `/v1/compliance/review/cases`.
2. **Credentials.** Authenticate with Google Cloud credentials.
3. **Permissions.** Grant the caller the IAM permissions for Safety Cases, which `roles/claude.admin` includes.

The developer therefore adds a second base URL to the client for these requests. The permissions apply to every workspace, so they should go to as few callers as possible.